**How to Send a First Message to Claude from C#**

These steps take a C# project from no dependency to a printed response, using the official Anthropic SDK for C#.

**1. Install the package.** Run this command for your project:

```bash
dotnet add package Anthropic
```

**2. Import the namespaces.** The starter program uses three: `System`, `Anthropic` and `Anthropic.Models.Messages`.

**3. Create a client.** `AnthropicClient` is the object that makes the call. In the starter program it is constructed with no arguments.

**4. Describe the request.** A `MessageCreateParams` object holds what you are asking for. Here it sets three properties: `MaxTokens`, `Messages` and `Model`.

**5. Send it and print the result.** Pass the parameters object to `client.Messages.Create`, await the call, and write the returned message to the console.

The complete program looks like this:

```csharp
using System;
using Anthropic;
using Anthropic.Models.Messages;

AnthropicClient client = new();

MessageCreateParams parameters = new()
{
    MaxTokens = 1024,
    Messages = [new UserMessageParam("Hello, Claude")],
    Model = Model.ClaudeOpus5_6,
};

var message = await client.Messages.Create(parameters);

Console.WriteLine(message);
```

Building the request and sending it are separate statements. Assigning `parameters` only describes the message. The line `var message = await client.Messages.Create(parameters);` is the one that sends it to Claude, and `Console.WriteLine(message);` displays what came back.